**The 4D Framework for AI Fluency**

The 4D Framework for AI Fluency identifies four core competencies: Delegation, Description, Discernment and Diligence. Combined, they can help a person make the most of interactions with AI tools such as Claude. The framework came out of a research collaboration between Professor Rick Dakan of Ringling College of Art and Design and Professor Joseph Feller of University College Cork. AI Fluency itself means the ability to collaborate effectively with AI tools.